Searchatlas is the name of the connector bundled in the SearchAtlas Toolkit plugin on the Claude marketplace, and it connects to `mcp.searchatlas.com`. The same plugin also includes a hook called `SessionStart`, which runs when a session starts. Both appear in the list of what the plugin includes, alongside its skill and its slash commands.